A data engineer has been copying results from one Claude Code terminal and pasting them into another. While watching a colleague's screen, he spots the names `ListAgents` and `SendMessage`, and he starts looking for how to run them himself.

He doesn't run them. Both tools belong to cross-session messaging, the Claude Code feature that passes text from one of a user's sessions to another, and Claude is the one that calls them. Claude uses `ListAgents` to discover the target session and `SendMessage` to send the text. A message starts in one of two ways. Claude may decide to send one unasked, for instance after making a change that affects work in another session. The engineer can also prompt for one by telling Claude what the other session should know or do.